**The startup banner and `/status` on Claude Platform on AWS**

The startup banner that Claude Code prints after you run `claude` shows `Claude Platform on AWS` whenever that provider, the Anthropic-operated Claude API with AWS authentication, is active. The `/status` command gives the details. Its `API provider` line reads `Claude Platform on AWS`, and the output lists your `Workspace ID` and the `AWS region`. A `Claude Platform on AWS base URL` entry is included if you set an override for the URL.

```bash
claude
```